A global enterprise SaaS company dropped $600,000 in annual licensing alongside a database migration that finished 58% faster. That was the low end of a 58% to 82% range of speedups over four customer engagements, counted separately from the Arborgold project. Further reported gains came in cloud operations, where 70% of remediation work was expedited and mean time to resolution fell by 40%. All of these figures were reported by the AWS consultancy Caylent for its work with Claude.